An instructor teaching an information retrieval course wants thirty students to turn text into vectors on the lab's own machines, without handing out API keys. Her starter code, written for `voyage-4`, allocates arrays 1024 numbers wide.

Those vectors are text embeddings. Anthropic makes no embedding model for Claude Platform, but Voyage AI by MongoDB publishes an open-weight one, `voyage-4-nano`, under the Apache 2.0 license. It is downloaded from Hugging Face at `voyageai/voyage-4-nano`, and the user runs it. Self-hosting is the route to plan for, because this model is not available through the Atlas Embedding and Reranking API.

The starter code needs a check. `voyage-4-nano` defaults to 2048 dimensions, whereas Voyage AI's other latest-generation text models (`voyage-4-large`, `voyage-4`, `voyage-4-lite`, and `voyage-code-4`) default to 1024. The instructor can widen the arrays or use another supported size: 256, 512, or 1024. Context length is 32,000 tokens.